**A deeply nested return value is refused**

Dmitri's Claude Code workflow script parses a long chain of linked records and returns the chain as one object, with each record nested inside the previous one. The chain is about 40,000 levels deep. The script used to work, but after an update it ended in an error about a limit.

Claude Code 2.1.299 (October 14, 2026) changed plugin hooks and workflow scripts to refuse values they hand back that nest deeper than 28,000 levels. The error names the limit. Workflow scripts previously allowed 100,000 levels, which explains why a value 40,000 levels deep was accepted before this release.

Dmitri can fix the script by handing back a shallower value, for example a flat list of records, so that the nesting stays within 28,000 levels. The same limit applies to values handed back by plugin hooks.